A podcast show-notes tool saw its reused-token count fall to zero after a release. The developer tries to work out from the numbers alone which line of the prompt changed, and the arithmetic leads nowhere.

In Claude API prompt caching, reads can land only on positions where a previous request wrote a breakpoint, the point set by `cache_control`. So when the prefix breaks, `usage.cache_read_input_tokens` collapses, often to zero. That shows that the prefix broke, but not where.

Two tools localize the point. A payload diff compares consecutive JSON request bodies with `cache_control` markers stripped, and the first divergence in the overlap is the break. Cache diagnostics, on platforms that have it, does the comparison server-side. Include a `diagnostics` object on every request, with `previous_message_id: null` first and the previous response's `id` afterward. Then `diagnostics.cache_miss_reason.type` names where the requests diverged: model, system, tools or message history.